Lena works on several branches at once using git worktrees and often starts Claude Code from a deep subfolder. She wonders whether she must approve her build command again in each location, and where those approvals are stored.

When she picks "Yes, and don't ask again" and the approval is a permanent one, such as for a Bash command or a WebFetch domain, Claude Code writes the rule to `.claude/settings.local.json` at the root of the git repository. From a worktree, that root resolves to the main checkout. The saved rule then covers future sessions anywhere in the repository, whether started in a subdirectory or in a worktree.

This location has exceptions. In some cases, such as outside a git repository or on Windows, Claude Code does not use the repository root and saves the rule elsewhere.